**Q: New to this. What do I check before round one of tuning a Claude-powered app against an eval?**

Prove two things before you start hill-climbing, the loop of running the eval, reading failures, changing something and rerunning. First, show that the mechanism you plan to tune is actually wired in, so that editing it can affect what the eval measures. Second, show that the headline number recomputes from the raw per-case results. Skip these checks and you may spend the loop tuning against a disconnected mechanism or a mis-aggregated score. You would be "improving" an artifact of the measurement and shipping nothing. Both proofs belong before the first round, not after the results start to look strange.